**One item to keep on the upgrade checklist**

An engineer planning a move from Claude Fable 5 to Claude Fable 5.1 may wonder which work can be skipped. Prompt rewrites generally can, since prompts for the older model should perform well as they are, though a handful of behaviors differ. Effort testing can't be skipped: `high` on one model and `high` on another involve different amounts of thinking. The step to repeat is the effort sweep, a comparison of all effort levels on your own evals.